An operations director at a small agency likes the idea of agents that build and check work over long stretches. His team has nobody to look after the scripts and machines that would keep them going, so he asks whether someone else can run that part.

The README of anthropics/cwc-long-running-agents names Claude Managed Agents as its hosted-runtime option. In this option Anthropic hosts the loop, the sandbox and the scheduling, so users don't run any of this themselves. The README lists it in the "Going further" table under "Hosted runtime" and links to the documentation at https://docs.claude.com/en/docs/managed-agents.

The repository's own custom harness works differently: it consists of hooks, an evaluator subagent and a loop that the user writes. That code is an event demo built for Code with Claude 2026 and is not maintained.